A marketing director argues that a new campaign tool is fine because the team has run a comparable program for years. Tomás, the privacy counsel, finds that nobody ever reviewed the older program. The use-case-triage skill in Anthropic's privacy-legal plugin (claude-for-legal repository) covers this argument: "We already do something similar" isn't a triage. The reason it gives is that existing processing that was never assessed doesn't grandfather new processing. The skill tells Claude to triage the new activity fresh if it is materially different in scale, purpose or data category. Tomás would describe the new tool to `/privacy-legal:use-case-triage`, including how it differs from the old program on those three points. The workflow then checks house triggers, mandatory GDPR assessment triggers if GDPR is in the company's footprint, and privacy policy conflicts, and returns a draft classification for his review.